# Four commits: adding a tide-times tool to a Rust harbor assistant

This history shows a tool (a function that Claude can ask the program to run) being added with the beta Anthropic Rust SDK.

**Commit 1: describe the input as a type.** No JSON schema gets written by hand. The `schemars` crate derives it from the struct and from the doc comments on it.

```rust
// cargo add anthropic schemars serde --features anthropic/schemars,serde/derive
#[derive(serde::Deserialize, schemars::JsonSchema)]
struct GetTides {
    /// The harbor to check
    harbor: String,
}
```

**Commit 2: register the tool.** The input type goes in the type parameter of `Tool::for_type`, and the tool's name is the argument. `.description()` adds the description, and `.add_tool()` on the builder includes the tool in the request. Both `params` and `reply` are `mut` because later rounds replace them.

```rust
let tool = Tool::for_type::<GetTides>("get_tides").description("Get tide times for a harbor");
let mut params = MessageCreateParams::builder()
    .model(Model::ClaudeOpus5_6)
    .max_tokens(1024)
    .add_tool(tool)
    .messages([MessageParam::user("When is high tide in Oban?")])
    .build();
let mut reply = client.messages().create(&params).await?;
```

**Commit 3: answer the calls.** A reply's tool calls come from `tool_uses()`. Mapping over them answers each one: `parse_input()` yields a `GetTides`, `call.result()` wraps the answer, and `collect` gathers everything into one `anthropic::Result`.

**Commit 4: repeat until done.** The work from commit 3 goes inside a loop that runs while the stop reason is `ToolUse`. Claude's reply is appended first, and the results come after it as a user message.

```rust
while reply.stop_reason == Some(StopReason::ToolUse) {
    let results = reply
        .tool_uses()
        .map(|call| {
            let GetTides { harbor } = call.parse_input()?;
            Ok(call.result(format!("High tide in {harbor} is at 14:10")))
        })
        .collect::<anthropic::Result<Vec<_>>>()?;
    params = params
        .add_message(reply)
        .add_message(MessageParam::user(results));
    reply = client.messages().create(&params).await?;
}
println!("{}", reply.text());
```